A platform on Amazon Bedrock that wants its end customers without Enterprise Frontier Safeguards (EFS) to reach Claude Fable models or Claude Opus 5.6 prepares its AWS account from the command line. The step takes a mode, `aws_review`, and a Region, here `us-east-1`, and is repeated for every Region in use. The subcommand that accepts them is `put-account-data-retention`:

```bash
aws bedrock put-account-data-retention --mode aws_review --region us-east-1
```